Say you've just switched a provider-managed PgBouncer to session mode, or reloaded your own, and self-hosted Claude Managed Agents sessions stop answering while some API calls fail. PgBouncer changed mode without a restart, and the silence can last several minutes unless the servers are restarted immediately afterward. With Docker Compose, go to the directory of the running stack and run `docker compose restart cma-server`, substituting `cma-onprem` on 0.15.0 or earlier. With Kubernetes, the command is `kubectl -n cma-server rollout restart deployment -l anthropic.com/role=server`.